Someone working alone may want Claude to generate code their way, deploy it by their own conventions, fill in their own document layout, or run a data pipeline built for one specialized job. Those individual needs are served on the Claude API by Agent Skills, which suit personal work as well as organizational work. A Skill bundle is a directory with `SKILL.md` at the top level plus supporting scripts or resources. Once uploaded, it is listed in the Messages API `container` alongside the code execution tool.